**Single-workspace setup on the Enterprise plan**

Launching Claude Tag setup for a single Slack workspace on the Enterprise plan turns on that workspace's own enable switch, **Enable Claude Tag in this workspace**. This has a later consequence. The **Respond in all channels** switch on the **Slack** page doesn't stop Claude where a workspace's own switch is on, so Claude goes on responding in that workspace even after an admin turns **Respond in all channels** off.